**Speeding up a Claude Code cloud setup script**

*My setup script runs installs in sequence and retries flaky ones with long sleeps in between. How do I get it under the time limit?*

Change both habits. A Claude Code cloud setup script has roughly five minutes to build the environment cache and should reliably finish in less.

Run independent installs in parallel by ending each with `&` and adding a final `wait`:

```bash
install-a &
install-b &
wait
```

The names `install-a` and `install-b` stand in for your own commands, and this pattern is for installs that don't depend on each other.

Then remove the long retry sleeps. A stalled retry loop counts against the budget just as real work does.